While Claude is in the middle of a long refactoring turn, a user of Nadia's editor plugin picks a different model from a dropdown. Nadia wonders whether she must interrupt the turn for the choice to count.

She doesn't. With the TypeScript Agent SDK's `Query` method `applyFlagSettings()`, the `model` key applies during the current turn.

```typescript
await q.applyFlagSettings({ model: "claude-opus-4-6" });
```

The response already being generated finishes on the old model. The rest of the turn, starting with the next call Claude Code makes to the model, uses the new one. Subagents keep their own model, so the dropdown doesn't affect them.

The Claude Code version matters: before v2.1.212, a mid-turn switch waited for the next turn. The method is TypeScript-only and requires streaming input mode.